Marta, a product manager, opens a status board that an engineer sent her. Before any live numbers appear, claude.ai asks for her permission. She declines, and the board loads with some panels empty.

The board is a Claude Code artifact, a live page on claude.ai, and it pulls current data through MCP connectors. By default those calls use the viewer's account, so claude.ai asks each viewer for permission before the page's first connector call. Declining doesn't block the page: Marta still sees it without its live sections. The same happens to a viewer who hasn't connected a connector the page uses.

Reloading the page brings the permission ask back. Connector calls from artifacts require Claude Code v2.1.209 or later and are available on Pro, Max, Ultra, Team, and Enterprise plans.